Rebuilding the login screen of a coworking desk-reservation app, a developer put the Claude logo after the label as a separate image file. She wants to know how Anthropic's version is structured.

In the Claude Platform OAuth samples for the sign-in and Linked billing buttons, the logo is part of the HTML. It is an inline `<svg>` inside the `<a>` element, placed before the words (path data shortened here):

```html
<a class="claude-button" href="/auth/claude">
  <svg xmlns="http://www.w3.org/2000/svg" viewBox="0 0 24 24" width="20" height="20" aria-hidden="true">
    <path fill="#D97757" d="..."/>
  </svg>
  Sign in with Claude
</a>
```

The SVG is 20 wide and 20 high, its `viewBox` is `0 0 24 24`, and it carries `aria-hidden="true"`. She can drop the image file and paste the sample's SVG. Claude Platform OAuth is a Beta Service; it might not be suitable for production use, and its endpoints, parameters and behavior can change.